A front-end contractor is hired to give a client's research chat new colours and a tidier conversation list. She needs to know where the browser code sits and how it gets built.

In the Chat SDK × Claude Managed Agents quickstart (`managed-agents/chat-sdk` in anthropics/claude-quickstarts), the chat page is in the `web/` directory. It is built with React and `useChat`, includes the sidebar and the activity feed that shows the agent's tool calls live, and is bundled by esbuild.

Her working loop starts with:

```bash
npm run dev
```

Edits to `web/` apply on browser reload, at `http://localhost:3000` by default. The page depends on server files she may want to read: `src/sessions.ts` supplies the sidebar's data, and `src/brief.ts` defines the card and trace formats that the page renders. The `useChat` conversation ID is a Managed Agents session ID.